Before any other skill in Anthropic's IP Counsel (ip-legal) plugin acts, it reads a living practice profile. That document describes how one particular practice handles intellectual property work, as opposed to an abstract account of how IP is done. The profile has to be learned from the practice itself, and producing it is the purpose of the plugin's `cold-start-interview` skill in the claude-for-legal GitHub repository.